**I manage an annual Claude Team subscription. How is the charge worked out when Standard seats get moved to Premium a few months in?**

It is prorated by the days left in the subscription year. Anthropic's example starts with an annual Claude Team plan that began on January 1 with 10 Standard seats. On April 1, five of those seats are upgraded to Premium seats, with 275 days remaining in the subscription year:

($80 × 5 seats × 12 months) × (275 days ÷ 365 days) = $3,616.44

The payment method is charged $3,616.44 on April 1, which covers the upgrades for the remainder of the subscription year. The example uses US prices and leaves out taxes, and prices are subject to change at Anthropic's discretion.